**Q: If I'm reading this right, a triple click is the way to grab a whole line or paragraph with Claude's beta browser toolset. Can it aim at an element too?**

You're reading it right, and it can. The `triple_click` action in the browser toolset of the Claude beta Messages API performs a triple left-click, which typically selects a line or paragraph. It acts either at a viewport coordinate or on an element by reference. An element reference, such as "ref_7", comes from a prior `read_page` or `find` result; it is scoped to the tab that produced it and becomes stale after navigation or a major re-render. The action's input type is `BetaBrowserTripleClickInput`, and `BetaBrowserTripleClickConfig` holds its config overrides.